**Q: How does an MCP client ask the server for a resource? What goes over the wire?**

It's a request followed by a response. In the Model Context Protocol (MCP), a resource is data that a server exposes to clients. To read one, the client sends a `ReadResourceRequest` that contains a URI, and the MCP server replies with the data.

The URI works as the resource's address: it tells the server which resource the client wants. For example, a server might expose its list of documents at `docs://documents`. A client that wants the list sends a `ReadResourceRequest` with that URI and receives the list in the response.